**Q: Fable, Opus, Sonnet, Haiku: which one is for what? And do we have to standardize on one?**

Anthropic's cost guide of August 4, 2026 matched each model in Claude's family to a type of work:

- Fable for the hardest problems
- Opus for long-horizon work and coding
- Sonnet for everyday work and analysis
- Haiku for high-volume and routine tasks

You don't have to pick only one. The guide said many organizations use several models, often on the same project. Its hypothetical example was an insurance company that might have a frontier model help an adjuster evaluate a complex commercial claim, while Haiku tags and triages the documents feeding into that evaluation.